# Why public channels are the default in Claude Tag

With Claude Tag, Claude works inside a team's workspace and can be reached in direct messages (DMs), private channels and public channels. When a request would sit comfortably in several of these, the public channel is the one to use. The reason is that the place where a question is asked determines who benefits from it. An answer posted in a public channel is there for colleagues to read, which spares them from asking the same thing again. An answer given in a DM reaches only the person who asked.

Three further advantages come with the public channel.

The first is shared work. Someone who comes across the thread may supply background the requester lacked, fix a detail, or take the task forward while the requester is away. Claude reads all of those replies.

The second is shared learning. When Claude saves a correction in a public channel, it goes into the channel's notes. Claude draws on those notes when replying to any member of that channel, so one person's fix improves later answers for all of them. A correction saved in a DM remains with the individual who made it.

The third is shared setup. A channel's connected tools, its instructions and its routines are configured a single time and then work for every member. With each addition, the next request takes fewer words and produces a better result.